**Glossary: the `cache_control` field in the Claude API**

**Breakpoint.** A `cache_control` marker that ends a cacheable prefix, the run of prompt bytes that later requests must match exactly. A request may carry no more than 4.

**Eligible block.** Any content block can hold the marker. That covers system text blocks, tool definitions, and five kinds of message content: `text`, `image`, `tool_use`, `tool_result` and `document`.

**`ephemeral`.** The value of `type` in both forms of the marker. Written alone, it selects the default lifetime of 5 minutes.

**TTL.** How long an entry lives. Adding `"ttl": "1h"` extends it to one hour. A long style guide used in irregular bursts might be marked like this:

```json
"system": [
  {
    "type": "text",
    "text": "<style guide>",
    "cache_control": {"type": "ephemeral", "ttl": "1h"}
  }
]
```

Dropping the `ttl` key returns the block to the 5-minute default: `"cache_control": {"type": "ephemeral"}`.

**Cache write.** The creation of an entry, billed above the normal rate. A 5-minute entry costs 1.25× the base input price and a 1-hour entry costs 2×. The hour-long entry survives gaps in bursty traffic, but more reads must follow before its higher write price is recovered.

**Explicit placement.** Attaching `cache_control` to chosen blocks, as in the example. It gives fine-grained control over where each of the up to 4 prefixes ends.

**Automatic placement.** Passing `cache_control` as a top-level argument to `messages.create()` instead of putting it on a block. The API sets the breakpoint on the last cacheable block. When fine-grained placement isn't needed, this is the simplest way to cache.